A board-game café chain generates its setup requests from a template that writes `null` for anything undecided. The developer hasn't picked which loyalty-program paths Claude should reach and assumes the stored token stays unused until then.

The opposite happens. In the Claude Tag API (beta, Claude Enterprise organizations only), sending JSON `null` for a credential's `path_prefixes` stores an empty list, and an empty list matches every path. Each of these values lets the credential apply to all paths on its allowed hosts:

```json
{"path_prefixes": null}
```

```json
{"path_prefixes": []}
```

Leaving the field out when adding a credential also defaults to every path. To narrow the token, the developer lists real prefixes, such as `["/v1/points/"]`, and limits the secret at the loyalty service as well, since prefixes don't replace that service's permissions.